Claude Desktop users who want Black Duck Signal's AI-powered security analysis available directly inside that application are the audience for one Claude marketplace listing. By that listing's account, the analysis reaches Claude Desktop through Black Duck MCP (MCP stands for Model Context Protocol), although the source content being scanned is processed at Black Duck's remote analysis endpoint. Black Duck MCP is offered as the plugin called Black Duck Security Scanner.